# Two Subscription Samples Compared in the Zoom Meeting SDK Bot Guide

The Meeting SDK Bot (Linux) guide, included in the partner-built Zoom plugin in the anthropics/knowledge-work-plugins repository, shows two ways for a bot to subscribe to raw meeting media. One is the `start()` method of its sample `RecordingSession` class; the other is the `subscribeToRawMedia()` function in Step 4. Both hand the SDK a delegate, the object through which media data reaches the bot.

| Aspect | `RecordingSession::start()` | Step 4 |
|---|---|---|
| Audio access | `GetAudioRawdataHelper()`, held as an `IZoomSDKAudioRawDataHelper` | `meetingService->GetMeetingAudioController()->GetMeetingAudioHelper()` |
| Audio call | `subscribe(&audioDelegate, true)` | `subscribe(audioDelegate, true)` |
| Video access | `createRenderer(&videoRenderer, &videoDelegate)`, giving an `IZoomSDKRenderer` | `meetingService->GetMeetingVideoController()->GetMeetingVideoHelper()` |
| Video call | `subscribe(activeUserId, RAW_DATA_TYPE_VIDEO)` | `subscribe(videoDelegate)` |

For audio, Step 4 declares its delegate as an `IZoomSDKAudioRawDataDelegate` and comments that `true` means mixed audio.

Video differs more. The class sets a resolution with `setRawDataResolution(ZoomSDKResolution_720P)` between creating the renderer and subscribing, and it passes a user ID. Step 4 passes only an `IZoomSDKVideoRawDataDelegate` and tests the returned `SDKError` against `SDKERR_SUCCESS` to catch a failure.

The class also supplies teardown code. Its `stop()` method unsubscribes whichever of the helper and renderer exist, and only then stops raw recording:

```cpp
if (audioHelper) {
    audioHelper->unSubscribe();
}
if (videoRenderer) {
    videoRenderer->unSubscribe();
}

auto* recordCtrl = meetingService->GetMeetingRecordingController();
if (recordCtrl) {
    recordCtrl->StopRawRecording();
}
```